A quantitative researcher has simulated how a new strategy would have done over past decades and wants the chart on the advisory firm's public social media feed. The SEC compliance checklist in Anthropic's Claude for Financial Advisors plugin (a July 2026 snapshot) classes such a backtest as hypothetical performance, along with projections and targets, and says it is generally prohibited for mass audiences. An open feed reaches that kind of audience. The checklist allows hypothetical performance only when three things are present: policies to ensure relevance to the audience's financial situation and objectives, sufficient information to understand the criteria and assumptions, and information on risks and limitations. Showing the chart to a narrower group would still require those policies, an explanation of how the simulation was built, and a statement of its risks and limits.